**Picking a Sonnet model for browsing on Amazon Bedrock**

Claude Sonnet 5.6 can operate a browser on the Claude API, but on Amazon Bedrock the Sonnet options are 5.5 and 5. Opus 5.6, Fable 5.2 and Mythos 5.2 are left off in the same way. The other Bedrock choices are Claude Opus 5.5, 5 and 4.8, Fable 5.1 and 5, Mythos 5.1 and 5, and Haiku 5.5, for 10 models in total. These cover the browser use tool, `browser_toolset_20260801`, on Amazon Bedrock's Messages API; Amazon Bedrock (bedrock-runtime) follows a different list.